`create_return`, `get_account` and `update_shipping_address` are the tools in the support-desk example of anthropics/single-agent-loop-kit that the 2026-10-09 single loop plan flags under hard limits that belong in a tool. `create_return` does not enforce this rule from `returns.md:15`, so the prompt is the only guard:

```
NEVER create a return unless check_return_eligibility returned eligible: true
```

The other two tools both return the full address. The rule "never reveal a full address" therefore holds only as long as two prompts, `account.md:4` and `router.md:20`, hold it.